**Q: Can I nest coordinators in Claude Managed Agents, so a coordinator's worker coordinates its own workers?**

No. A `coordinator` roster (the `agents` list under `multiagent` in the beta Create Agent endpoint, POST `/v1/agents`, header value `managed-agents-2026-04-01`) has a depth limit of 1: an agent that it references must not have `multiagent` set itself.

Other rules govern the roster too. Every referenced agent has to exist and can't be archived. Entries must point to distinct agents once `self` and plain ID strings are resolved, so listing one agent both as a string and as a `{"type":"agent"}` object counts as a duplicate. The `{"type":"self"}` entry, which stands for the agent owning the configuration, can appear once at most. Anthropic's recommendation is to use `multiagent_20261001` instead of `coordinator`.